**Q: If the eval script for my Claude application ever stopped matching production, wouldn't I see errors? I kept a separate Claude call in there for simplicity.**

You wouldn't, and that is the danger. A Claude call rebuilt from scratch inside the eval script diverges silently. Suppose someone rewrites the production prompt or adds a tool. Your copy keeps running and keeps producing scores, but those scores describe the copy and not the app your users reach. The runner, meaning the script that feeds each input to the app, must call the application's actual entry point, the same one production uses. Remove the duplicate call and have the runner invoke the real code path, so the eval measures what you deploy.